**Q: If I put `docs.example.com` in `network.allowRead` in srt, I can leave it out of `allowedDomains`. Correct?**

Correct. In the Anthropic Sandbox Runtime (srt), a host listed in `network.allowRead` or `network.allowWrite` needs no `allowedDomains` entry. Two details qualify that.

First, masked credentials still go by `allowedDomains`, so a listing in the request rules does not stand in for it there.

Second, a request to such a host that neither `allowRead` nor `allowWrite` covers is asked about, whatever `allowedDomains` says. A read is a `GET` or `HEAD` request with no body, and anything else is a write. With `docs.example.com` only in `allowRead`, a write to it is therefore asked about even if you also add the host to `allowedDomains`.